**Two annoyances with the MCP Inspector: the web UI pops open a browser on every launch, and the CLI won't open one for OAuth when I run it without a terminal. Is there a setting for either?**

One environment variable covers both: `MCP_AUTO_OPEN_ENABLED`. Setting it to `false` means a browser is never opened. In the web client, leaving it unset opens the UI at launch, which is what you're seeing.

```bash
MCP_AUTO_OPEN_ENABLED=false mcp-inspector --web
```

In the CLI, unset opens a browser only on a TTY (an interactive terminal). Setting `true` forces auto-open and lets interactive OAuth run without a TTY. The variable is read by the web client, the CLI and `mcpdo`, the separate experimental connection client. The TUI does not read it.